**`SessionStore.load()`: deep-equal returns**

The `SessionStore` contract in the Claude Agent SDK defines how an adapter stores and returns session transcript entries. Its `load()` method must return entries that are *deep-equal* to what was stored; they do not have to be *byte-equal*. An entry whose object keys come back in another order therefore satisfies the contract. This is why the key reordering done by Postgres `jsonb`, the type used by the Python reference adapter `PostgresSessionStore`, is explicitly allowed. The SDK never byte-compares stored entries.